**Extensions show as disabled, but I want proof that Claude Desktop read my device policy. Is there something I can export?**

Yes. In Claude Desktop, go to **Help > Troubleshooting > Generate Diagnostic Report** and click **Export to file**. In the saved `.zip` file, `managed-config.txt` lists `isLocalDevMcpEnabled` and `isDesktopExtensionEnabled` with their values, and marks a value as a default if the policy didn't set it. If the report has no `managed-config.txt`, Claude Desktop read no key from the policy.

The report helps because the settings pages show only that a feature is off, not which setting did it. When preparing Cowork (local mode) for the HIPAA configuration on Claude Enterprise, quit and reopen Claude Desktop after deploying the Claude Desktop policy, then generate the report.